**Q: Zoom Video SDK for Web. Which event tells me the live stream's status changed, and what does the handler get?**

Listen for `live-stream-status`. The Zoom Video SDK for Web fires it when the live stream status changes, and the handler receives a single `LiveStreamStatus` value as its argument. The value is passed directly, not wrapped in an object with a `status` field. In the events reference of the partner-built Zoom plugin for Claude, it is the one event listed under Live Stream Events, with this signature:

```typescript
client.on('live-stream-status', (status: LiveStreamStatus) => {});
```